A developer in Tokyo using Claude Code through Amazon Bedrock wondered why teammates in other offices had newer models while she did not. Her first idea was to type the new model's full name by hand.

Claude Code 2.1.354 (December 21, 2026) kept Bedrock on an older Opus and Sonnet in the EU, Japan and Australia while those regions have no 5.6 profile. To get past that, she can move all models to global profiles:

```bash
export ANTHROPIC_BEDROCK_REGION_PREFIX=global
```

Her workaround has a side effect. On Bedrock, a full model ID such as `claude-opus-5-6` can go to the `global.` profile if the region has none of its own. Anyone who wants requests to stay in their region should map that ID to a regional profile in the `modelOverrides` setting.